`GetAudioStatistics()` and `GetVideoStatistics()` supply the metrics for the Monitoring & Quality Bot example in the Zoom plugin's Meeting SDK Linux guide. From audio it reads jitter and `packet_loss_percent`, alerting when loss exceeds 5%. From video it reads fps and width, alerting below 15 fps. Each stats pointer is tested for null before use.

```cpp
auto* audio_stats = meeting_info->GetAudioStatistics();
if (audio_stats) {
    int jitter = audio_stats->jitter;
    int packet_loss = audio_stats->packet_loss_percent;

    if (packet_loss > 5) {
        alert("High packet loss: " + std::to_string(packet_loss) + "%");
    }
}
```